**Keeping conda and Kubernetes files out of a Managed Agents sync**

A conda `environment.yml`, a Kubernetes `deployments/` folder and Claude Code plugin files all have names that match Managed Agents resource files. In a repository cloned from someone else, such look-alikes may be present without anyone having opened them. A directory walk would treat them as resources and apply them. To avoid that, list the individual files you authored when running the Anthropic CLI's `ant apply`, and pass `.` or a directory only if the entire tree is meant to be applied.